Claude Fable 5.2 takes two kinds of input, text and images, and responds in text only. The model's context window holds 1M tokens. Output is capped at 128K tokens, a figure that is the limit on the synchronous Messages API. A developer can, for example, send Claude Fable 5.2 an image of a chart along with a written question and receive a written answer.